People on Pro, Max, Team or Enterprise plans who run Claude Desktop on macOS, together with Claude in Chrome, are the audience for a beta that lets Claude sign in with 1Password logins during browser tasks. That beta is the 1Password integration for Claude, and these availability terms come from Anthropic's announcement of July 16, 2026.